Accenture contrasted two ways of approaching AI agents in Anthropic's 2026 State of AI Agents report. Companies that treat agents as a technology implementation challenge will see incremental gains, it argued. Companies that recognize the shift as a "reinvention imperative" will, in Accenture's words, "create compounding advantages that become impossible to replicate."